A freelance developer reads a stored credential's host list and finds a single entry, `*.example.com`. Some of his requests go to `api.example.com` and others go to the bare `example.com`, and he assumes that the one entry covers both.

It covers only the first. The list is `allowed_hosts`, the destination hosts of the outbound requests that an Anthropic vault credential's secret is substituted into. In the Anthropic Terraform provider (public beta), the `anthropic_beta_vault_credential` data source shows it read-only at `auth.environment_variable.networking.limited.allowed_hosts`.

Two matching rules apply. An entry matches the request host exactly. A wildcard entry such as `*.example.com` matches any subdomain of `example.com` but not `example.com` itself. So `api.example.com` matches his wildcard as a subdomain, while the bare `example.com` does not and would need an exact entry of its own.